Research Report Writer is a plugin listed in the Claude marketplace on claude.com. Its listing describes the basic exchange this way: a user asks a question, and the plugin returns a short report in which the source appears beside each figure. A reader of that report can therefore see, number by number, where each value came from.